The Masjidbox plugin for Claude reports the times of a masjid (mosque), and its marketplace listing describes two origins for them. The first is the masjid itself, which supplies the times when it publishes them. The second applies when a masjid publishes no times: in that case they are calculated with that masjid's method. The listing adds that every answer says which of the two was used.